**My understanding is that Bedrock data retention gets enabled model by model. We enabled it for Claude Fable only, so Claude Opus 5.6 traffic isn't stored, correct?**

That's mistaken. The Amazon Bedrock data retention setting applies across your AWS account, in each region where you set it. If it's already on because someone wanted to use Claude Fable, prompts and responses for Claude Opus 5.6 are retained too. This holds unless Anthropic or AWS has confirmed that your account can use Claude Opus 5.6 with zero data retention.

When you work out what applies to a given workload, look in two places. One is the account setting in the region you're using. The other is the project, since a project can also have its own retention setting.